Message threads are a Claude API latency lever for a long, growing conversation that gets uploaded again on every call. They are used on top of prompt caching, as an addition to it. Three kinds of workload are a poor fit: tasks that finish in one call, code that rewrites the conversation history, and workloads that need context editing or compaction.